The maintainer of a Java desktop writing tool plans to move to Claude's Java SDK 3.0.0. She has reviewed what API version `2026-10-21` changes and assumes her checklist is complete. Her app's credits screen lists the SDK under the MIT License.

Two items are missing. First, the SDK and CLI releases that send `2026-10-21` by default also have breaking changes that don't depend on the API version. Reviewing the API version alone doesn't cover them, so she should read "SDK and CLI changes" too. Second, these releases are licensed under Apache 2.0 instead of the MIT License, so the credits entry should say Apache 2.0 after the upgrade.

Both points apply to the whole set: Python SDK 2.0.0, TypeScript SDK 1.0.0, C# SDK 13.0.0, Go SDK 2.0.0, Java SDK 3.0.0, PHP SDK 1.0.0, Ruby SDK 2.0.0, and `ant` CLI 2.0.0.